**Retiring the tool-call counter**

Some agent code counts tool calls and demands a status message whenever the count reaches, say, three. If yours does this and was built for Claude Opus 4.1, 4.5 or 4.6, revisit it when you migrate. Claude Opus 5.6 already produces updates of its own in long agentic tasks, so drop the fixed schedule and prompt for progress updates.